**Sanity-check my math on Claude API workspace limits?** *Our organization gets 2,000,000 input tokens per minute on a model. I limited one workspace to 1,500,000, so the other workspaces are stuck at 500,000 permanently, correct?*

No. They are down to 500,000 only while the limited workspace uses its full 1,500,000. A workspace rate limit is a ceiling on that workspace and sets nothing aside for it, so any portion it leaves unused is open to the others:

| Limited workspace uses | Left for other workspaces |
| --- | --- |
| 1,500,000 (its limit) | 500,000 |
| 1,000,000 | 1,000,000 |
| 0 | 2,000,000 |

When that workspace is idle, the rest can draw on the organization's entire 2,000,000 input tokens per minute.